**Does the employment-legal investigation skill only point to US state bars when you need to find a lawyer? We're in Scotland.**

It covers more than the US. For a non-lawyer who needs an attorney, solicitor, barrister or other authorised legal professional before answering a charge, demand or complaint, the internal-investigation skill in Anthropic's claude-for-legal employment-legal plugin says to contact the professional regulator for a referral service.

For Scotland it names the Law Society, as it does for Northern Ireland, Ireland, Canada and Australia. In England & Wales it lists the SRA or the Bar Standards Board, and in the US the state bar. Anywhere else, the advice is to approach your jurisdiction's equivalent body.